**I've got a pile of Wyndham points sitting around and no idea what to do with them. Can Claude help with that?**

Yes, through the Wyndham Hotels and Resorts plugin for Claude. Its listing in the Claude marketplace says you can explore how to use and maximize your Wyndham Rewards points for free and discounted nights around the world. That covers two kinds of redemption, free nights and discounted nights. For a starting point, the listing suggests this prompt: "Which Wyndham hotel near a beach in Europe gives me the best value for 100,000 Wyndham Rewards points?"